Chat is one of three surfaces compared in the Claude product matrix, a table in Anthropic's Claude Cowork product guide that shows when to use which product. The matrix says Chat is best for conversational drafting, research and analysis in a chat interface. Its primary users are listed as "Anyone," and it runs in the browser, on desktop and on mobile. The example task is "Summarize this report and draft a response."